A team might want one Claude Managed Agents session to use a different set of MCP servers or skills while the shared agent stayed as it was. From June 30, 2026, session creation allowed that, and the model, system prompt and tools could be swapped the same way. Nothing was written back to the agent. The request passed `agent` with this type:

```json
"type": "agent_with_overrides"
```